A museum ticketing backend keeps a folder of hand-edited JSON files describing each function Claude may call. Someone renamed a field in the Go code last week, the JSON did not follow, and the two drifted apart.

The Tool Runner in the Claude SDKs, currently in beta, generates tool schemas automatically from code. What it reads depends on the language:

| SDK | Schema comes from |
|---|---|
| Go | `jsonschema` struct tags |
| Python | function signatures |
| TypeScript | Zod schemas |
| Java | annotated classes |
| Ruby | `BaseTool` subclasses |

For the museum's Go service, tagging the input structs with `jsonschema` tags replaces the folder of JSON. Raw JSON Schema is still what the manual approach uses, along with PHP's `BetaRunnableTool` and SDKs that lack tool runner support.